**Must every run summary include a workflow printout?**

*I'm building a nightly report for Claude Managed Agents dynamic workflow runs: did it finish, what was the result, what did it cost. I assumed I'd have to ask the agent for its workflow each time. That adds up, doesn't it?*

Leave that step out. In Managed Agents (beta), the workflow text is not needed to follow a run or to report its result or cost, and printing it is a paid turn. Events track the run: `workflow_run.created` opens it and `workflow_run.status_ended` closes it, as in this case from a Python event loop:

```python
case "workflow_run.status_ended":
    print(f"Run {event.workflow_run_id} ended: {event.result.type}")
```

Save the printout for cases such as improving a finished run's quality, cost or speed, or results that differ between runs.